Hours into a large refactor, a game developer found that Claude Code's auto mode had stopped feeling automatic. Every tool call either asked for his approval or failed, and his fix was to abandon the conversation and begin a fresh one.

The cause was length. In auto mode, a client-side safety classifier reviews the conversation, and his had grown too long for it to review. Claude Code 2.1.288, released on October 2, 2026, improved this case: a conversation too long for the client-side safety classifier to review was compacted, meaning shortened, instead of prompting for, or failing, every tool call.

He can stay in the same session on 2.1.288 or later, and he should expect a compaction when the conversation outgrows what the classifier can review. To check his installed version he runs:

```
claude --version
```